Claude Tag read-only mode refuses two manual removals but permits two Slack actions with similar effects. Removing a channel from Claude Tag is refused, unless the channel has a setting that stops the Claude Tag API from removing it. Disconnecting a workspace or Enterprise Grid in claude.ai is refused too. Deleting a channel in Slack is allowed and also removes the channel from Claude Tag. Uninstalling Claude's Slack app is allowed, and it can disconnect a workspace and delete the workspace's data. The API is a beta for Claude Enterprise organizations only.